Reviewing a pull request for a music-lesson app, a tech lead notices that the code for entering a Zoom call on iPhone only handles success. She wants to know how a failure would reach the JavaScript side before she approves it.

According to the native bridge notes in the Zoom plugin, a partner-built Claude plugin for building and debugging Zoom integrations, the iOS bridge of the Zoom Meeting SDK React Native wrapper handles both outcomes through promises. The bridge is the native code between React Native and Zoom's iOS SDK. There, `joinMeeting` and `startMeeting` call native meeting service methods and then resolve or reject promises.

Her review comment can be specific: code that calls `joinMeeting` or `startMeeting` on iOS needs a path for a rejected promise as well as a resolved one. For Android, the notes describe the same two calls as resolving numeric result codes.